**My streaming agent in TypeScript occasionally blows up in the middle of `for await` when Claude is writing tool arguments. How should I recover?**

With `client.beta.messages.toolRunner` and `stream: true`, tool-input JSON that the SDK cannot parse at all rejects the loop. Catch the error, rethrow anything that is an `Anthropic.APIError`, and re-issue the turn, capping consecutive failures. A consumed runner cannot be iterated again, so build a fresh one from `runner.params`, which holds the conversation so far. This sketch assumes `runner` was declared with `let` and omits `stop_reason` checks:

```typescript
for (let attempt = 0; ; attempt++) {
  try {
    for await (const messageStream of runner) {
      await messageStream.finalMessage();
      attempt = 0; // the turn completed
    }
    break;
  } catch (err) {
    if (err instanceof Anthropic.APIError || attempt >= 2) throw err;
    runner = client.beta.messages.toolRunner({ ...runner.params });
  }
}
```